Joining, leaving, errors and passwords are the session events that a Zoom Video SDK application on Linux handles in C++. A needed password and a wrong password have separate callbacks, `onSessionNeedPassword` and `onSessionPasswordWrong`, and both are given an `IZoomVideoSDKPasswordHandler* handler`. Errors go to `onError`, with a `ZoomVideoSDKErrors` value and an `int`. Join and leave use the parameterless `onSessionJoin()` and `onSessionLeave()`. The Zoom plugin's Linux API reference in anthropics/knowledge-work-plugins groups all five under "Session" in the callback interface `IZoomVideoSDKDelegate`.

```cpp
virtual void onError(ZoomVideoSDKErrors errorCode, int detailErrorCode) = 0;
virtual void onSessionNeedPassword(IZoomVideoSDKPasswordHandler* handler) = 0;
```